**Q: I'm building with Claude Managed Agents and want my agent to use an MCP server that needs credentials. Should the token go in the agent definition?**

Keep it out. In Managed Agents, where MCP connector support is in beta, the setup is split in two. The MCP (Model Context Protocol) servers are declared on the agent. Credentials come from each session, which supplies them by referencing a vault. As a result, the agent definition holds no secrets.

This differs from the Messages API, where you pass `mcp_servers` on every request and place an OAuth access token in `authorization_token` yourself. The Managed Agents route is available on the Claude API, Claude Platform on AWS, and Claude Models on Google Cloud (Anthropic managed).